A platform engineer named Tomasz maintains his company's list of internal Claude tooling. He wants to record whether the Zoom plugin's iPhone support-center guidance is something colleagues call up directly, and which phrases are tied to it.

The front matter of the `contact-center/ios` skill, part of the partner-built Zoom plugin in `anthropics/knowledge-work-plugins`, answers both questions. The skill, which covers the Zoom Contact Center SDK for iOS, is marked as not user-invocable and lists six triggers:

```yaml
user-invocable: false
triggers:
  - "contact center ios"
  - "zcc ios"
  - "zoomccinterface ios"
  - "handleRejoinVideoOpenURL"
  - "zoomccservicedelegate"
  - "scheduled callback ios"
```

Tomasz can note that the list mixes plain phrases such as "contact center ios" and "scheduled callback ios" with code-style names such as "handleRejoinVideoOpenURL" and "zoomccservicedelegate".